A week after rolling out cost codes, an administrator at a software company finds that much of the developers' Claude Code usage carries no code. The developers say nothing ever prompted them.

That matches how project tags in Claude Enterprise behave. If no project or tag is set, Claude Code usage isn't tagged, and there's no warning unless the organization requires a tag. The administrator has to let users know.

Her announcement can name the ways to attribute usage: run `/project` with a project's ID or URL, or run `/tags` for work outside a project (both in Claude Code 2.1.345 or later), or set `attributionProject` in a settings file. An Owner can also set a tag's Chats and sessions option to "Required," which makes users set a value on new chats and sessions; the tag must use "Predefined values only."